`CMA_PUBLISH_ADDRESS`, set in `.env`, chooses the address on which the Docker Compose stack for self-hosted Claude Managed Agents publishes port 8400, the server's API port. By default the stack publishes it on the Docker host's loopback address, `127.0.0.1`. Run Docker Engine 28.3.3 or later: under some earlier releases, machines on the host's local network can reach a port that is published on loopback.